**Poll app sample: capabilities and invitations**

The poll app sample in the Zoom plugin's In-Meeting Apps guide, from Anthropic's `knowledge-work-plugins` repository, declares four capabilities when it configures `zoomSdk` (imported from `@zoom/appssdk`): `shareApp`, `getMeetingContext`, `getMeetingParticipants` and `sendAppInvitation`. It brings other participants in through `zoomSdk.sendAppInvitation`, passing an `action` of `'open'` and a `message`.

```javascript
await zoomSdk.config({
  capabilities: [
    'shareApp',
    'getMeetingContext',
    'getMeetingParticipants',
    'sendAppInvitation'
  ]
});

await zoomSdk.sendAppInvitation({
  action: 'open',
  message: 'Join the poll!'
});
```